Claude Managed Agents supports self-hosted sandboxes (beta) on Claude Models on Google Cloud (Anthropic managed), with two limits. First, memory stores (beta) aren't supported inside a self-hosted sandbox, so any session that uses one has to run in a cloud environment. Second, the pre-built workers that Anthropic ships in the `ant` CLI and the Python, TypeScript, and Go SDKs don't support this offering. You write your own worker, and it calls the Environments Work endpoints directly.